# Reference: events a Claude Managed Agents client has to act on

Runtime code for Claude Managed Agents reads a stream of events from a session, which is a single run of an agent hosted by Anthropic. The entries below pair each event with the client's duty. They hold for any SDK language.

**Tool-use events with `evaluated_permission` set to `ask`.**
The agent wants to run a tool, and the call is paused for confirmation. Reply with a `user.tool_confirmation` event at the moment the tool-use event shows up. This applies to every event carrying `ask`.

**`agent.custom_tool_use`.**
This event represents a call by the agent to one of its custom tools. The runtime code needs a handler for it, and each occurrence must be handled.

**`span.model_request_end`.**
Usage information is carried here. Code that tracks what a session consumes reads it from this event.

**`session.status_idle`.**
The correct reaction depends on `stop_reason`. With `requires_action`, keep the loop running. With any other value, break. Note that breaking does not always mean the session is over: `budget_reached` ends the loop, yet the session can resume once its budget is changed or removed.

**`session.status_terminated`.**
Break out of the loop.

The same rules in compact form:

| Event | Leave the loop? | Work to do |
|---|---|---|
| Tool use, `evaluated_permission` is `ask` | No | Send `user.tool_confirmation` |
| `agent.custom_tool_use` | No | Handle the custom tool call |
| `span.model_request_end` | No | Read usage |
| `session.status_idle`, `requires_action` | No | Continue reading events |
| `session.status_idle`, any other `stop_reason` | Yes | Check for `budget_reached` |
| `session.status_terminated` | Yes | None inside the loop |